**Q: In Python, where do I choose what happens when a replayed thinking block no longer matches its conversation? I'm on Claude Sonnet 5.5.**

Call the Claude API through `client.beta.messages.create`, add the `thinking-binding-controls-2026-08-01` beta, and put `block_binding` inside `thinking`. Use `"drop_block"` to discard the stale block or `"error"` to reject the request.

```python
import anthropic

client = anthropic.Anthropic()
try:
    response = client.beta.messages.create(
        model="claude-sonnet-5-5",
        max_tokens=16000,
        betas=["thinking-binding-controls-2026-08-01"],
        thinking={
            "type": "adaptive",
            "display": "summarized",
            "block_binding": {"prefix_mismatch_behavior": "drop_block"},
        },
        tools=tools,
        messages=messages,
    )
except anthropic.BadRequestError as e:
    print(e)
```

`tools` and `messages` are your tool definitions and history. The 400 errors for a bad signature or a mismatched prefix are raised as `anthropic.BadRequestError`. Accounts created on or after August 31, 2026 get the 400 on mismatch by default; with the beta header, behavior is the same on any account.